Before approving a new integration for her museum's digital team, Priya, the collections coordinator, wants a sense of its scope. Is it a narrow helper with two or three actions, or something broad enough for daily work on the image archive? The Cloudinary connector's entry in the Claude marketplace lists 22 tools. They cover uploading assets (`upload-asset`), downloading them (`download-asset`), editing and deleting them (`asset-update`, `delete-asset`), listing them (`list-images`), handling folders (`create-folder`), relating assets to one another (`create-asset-relations`), searching (`search-assets`), and usage details (`get-usage-details`). With that count and range in hand, Priya can compare the full tool list on the marketplace page against the tasks her team performs.